**Who user profiles are for**

User profiles are designed for platforms that offer Claude in a product or service to people outside their own company. Each profile is an opaque ID for one end customer. In some cases the feature is required, including when Anthropic has told the platform to use it. A company whose Claude usage is entirely its own doesn't need user profiles.